# Readiness Q&A: before you select the broker flow

An identity administrator and a device administrator can settle these points before Claude Desktop on 3P starts using the OS identity broker, the operating system component that performs Microsoft Entra ID sign-in.

**Does any identity provider work?**
No. For LLM gateway, Amazon Bedrock and Workforce Identity sign-in, the broker requires Microsoft Entra ID. Look at `issuer` in `inferenceGatewayOidc`, `inferenceIdpOidc` or `inferenceVertexWorkforceOidc`, whichever you use. It has to follow the pattern `https://login.microsoftonline.com/TENANT_ID/v2.0`.

**Is there anything to install on Windows?**
The Windows broker, Web Account Manager (WAM), is part of the operating system. What matters is the device's relationship with Entra: joined, hybrid joined or registered. One of those states is needed so that the broker has a work account to present.

**What does each Mac need?**
A Mac needs Intune Company Portal, enrollment in an MDM (device management system), and registration in Entra ID. It also needs an Extensible SSO configuration profile, delivered by the MDM, whose type is Redirect and whose target is the Microsoft Enterprise SSO plug-in. If that profile is missing, the broker is unavailable.

**Our Conditional Access policy requires a compliant device. Is registration enough?**
It is not. A Windows device must additionally be marked compliant in Intune, or hybrid joined, according to what the policy requires. A Mac must be marked compliant in Intune as the policy requires.

**Our Macs are managed by an MDM other than Intune. How does compliance get reported?**
Use the partner device-compliance integration, which passes compliance status to Intune and Entra.